A podcast platform's agent transcribes episodes through a custom tool that the platform's own worker runs. A producer uploads the wrong file and clicks Cancel. The developer kills the worker job, but the session never hears about it.

Ending a custom tool call early in a Claude Managed Agents session with async tools (beta, header `managed-agents-2026-04-01`) takes two steps, whether the cause is a user's request or the client's own time limit. First, stop the work in your own code. Then send a `user.custom_tool_result` event with `is_error` set to `true`. That field is `isError` in Java and PHP, and `IsError` in C# and Go. The text of the result should say that you stopped the call and whether you know the outcome, for example: "Stopped at the producer's request. No transcript was saved."